Kwame, a data analyst working in a notebook, wants Claude to write a whole web page and would like to watch the code appear as it is written.

Streaming with the Anthropic Python SDK does this, and the Claude Cookbook's frontend aesthetics notebook shows the pattern. The client reads its key from the `ANTHROPIC_API_KEY` environment variable. `client.messages.stream` opens the stream for `claude-sonnet-5-5` with `max_tokens=64000`, and `stream.text_stream` yields pieces of text that Kwame accumulates in `full_response`:

```python
import os
from anthropic import Anthropic

client = Anthropic(api_key=os.environ.get("ANTHROPIC_API_KEY"))

full_response = ""
with client.messages.stream(
    model="claude-sonnet-5-5",
    max_tokens=64000,
    system=system_prompt,
    messages=[{"role": "user", "content": user_prompt}],
) as stream:
    for text in stream.text_stream:
        full_response += text
```

He supplies `system_prompt` (role, stack and design guidance) and `user_prompt` (the page he wants). Inside the loop, the notebook also refreshes a display with the escaped text so far.